**Why a labelling request keeps being refused**

Marek maintains a self-hosted environment for a game studio. His script tries to attach a build number to a running job, and the request is turned away. He first sent the environment key, then the `secret` value from the job's own record, and neither worked.

Both refusals are expected. Update Work Item, the beta Claude API endpoint at `POST /v1/environments/{environment_id}/work/{work_id}`, changes the metadata of a work item (a unit of work in a self-hosted environment). It accepts a Claude API key, and it rejects the environment key as well as the work item's `secret`. Marek's fix is to send his API key:

```bash
-H "Authorization: Bearer $ANTHROPIC_API_KEY"
```

The rule differs on two platforms. Anyone calling through Claude Platform on AWS or Claude Models on Google Cloud (Anthropic managed) authenticates with that platform's credentials instead.